A developer at an investment firm has been asked to build an automated process on top of public company data, and she wants to know whether a given provider is meant for that job or only for manual reading. Quartr's listing in the Claude marketplace names three uses for which Quartr presents itself as ideal: financial research, investment analysis, and "building data-driven workflows on institutional-grade public company data." Her project falls under the third. She also cares whether data shows up dependably and on time. On that point the listing claims "Best-in-class reliability and timeliness." Both the quality claim and the list of ideal uses are Quartr's own statements about its plugin, so she notes them as what the vendor asserts.